As a Claude Code conversation fills up the model's context window, it eventually reaches a level that triggers compaction. That level is called the auto-compact window. A user may ask for a window larger than the model can hold, but the request has a ceiling: however the size was configured, Claude Code limits it to the context window of the model in use.